**Four hook events in the order a Claude Code session meets them**

The December 11, 2025 claude.com article on configuring hooks lists eight hook events in Claude Code, each a moment at which user-defined automation can run. Four of them mark the conversational milestones of a session.

**1. The session opens: SessionStart.** This event fires for a new session and for a resumed one. Whatever the command prints to stdout becomes context. Running `git status --short && echo '---' && cat TODO.md` here loads the git status and TODO list before any work begins. Branch names, recent commits, a sprint backlog or environment-specific configuration details can be supplied the same way.

**2. A prompt is sent: UserPromptSubmit.** The hook runs after submission but before Claude processes the prompt, and its stdout joins the prompt in Claude's context. At this point a script can add project priorities, recent error logs or test results, validate the prompt, or block certain requests based on their content.

**3. A subagent finishes: SubagentStop.** If the work involved a subagent created via the Task tool, this event fires when that subagent completes. It behaves like Stop and has the same configuration structure, but it concerns the subagent and not the main agent. Quality checks on the output, follow-up actions and activity logs for debugging or auditing fit here.

**4. Claude finishes responding: Stop.** Where Claude would normally wait for the next input, the Stop script can examine the result. JSON containing `"continue": true` sends Claude back to work, for instance until a checklist is complete. Stop hooks also verify passing tests or compiling code, and can trigger an end-of-session summary.